An admin screen that labels each Agent Skill by type has two tools in the Claude Python SDK. It can fetch the whole paginated list for the workspace and read the type that each Skill reports about itself, found at `skill.source.type`. Or it can have the API do the filtering and return a single type, such as the custom Skills your team uploaded, by setting the List Skills `source` parameter.

```python
client = anthropic.Anthropic()

for skill in client.skills.list():
    print(f"{skill.id}: {skill.display_name} (source: {skill.source.type})")

custom_skills = client.skills.list(source="custom")
```